**Q: My veloVI streamlines are chaotic and nothing lines up with my marker genes. That has to mean a technical failure, doesn't it?**

Not necessarily. Random or chaotic streamlines and no correlation with known markers are the two signs of a poor RNA velocity signal, according to the veloVI reference in the scvi-tools skill of Anthropic's bio-research plugin. Technical issues are only one of three things that the reference says such a signal may indicate.

Another is insufficient unspliced reads. RNA velocity models unspliced RNA (newly transcribed, with introns) together with spliced RNA (mature mRNA), and their ratio indicates whether a gene is being upregulated or downregulated. The third possibility is that the cells are at steady state. The reference offers all three as possible explanations, using the words "May indicate", and does not rank them.